**A pairing session on thinking blocks and Claude token counts**

Two engineers were adding a size check to a math tutor built on Claude Opus 5.6 with the Python SDK. The junior one had stored earlier replies together with their thinking blocks, which hold the model's reasoning, and asked whether the token counting endpoint would take them.

The senior engineer said it would, and typed the call. `count_tokens` accepts a `thinking` parameter, and an earlier assistant turn can be a list holding a `thinking` block, with its `thinking` and `signature` fields, followed by a `text` block:

```python
client = anthropic.Anthropic()

response = client.messages.count_tokens(
    model="claude-opus-5-6",
    thinking={"type": "adaptive"},
    messages=[
        {
            "role": "user",
            "content": "Are there an infinite number of prime numbers such that n mod 4 == 3?",
        },
        {
            "role": "assistant",
            "content": [
                {
                    "type": "thinking",
                    "thinking": "This is a nice number theory question. Let's think about it step by step...",
                    "signature": "EuYBCkQYAiJAgCs1le6/Pol5Z4/JMomVOouGrWdhYNsH3ukzUECbB6iWrSQtsQuRHJID6lWV...",
                },
                {
                    "type": "text",
                    "text": "Yes, there are infinitely many prime numbers p such that p mod 4 = 3...",
                },
            ],
        },
        {"role": "user", "content": "Can you write a formal proof?"},
    ],
)

print(response.json())  # e.g. { "input_tokens": 88 }
```

"Does old reasoning always add to the total?" the junior asked.

"That varies by model," came the answer. "Some models keep thinking from all prior turns, and on those the earlier blocks are input tokens. Others keep only the last turn. There the API strips the blocks from previous assistant turns, and they are left out of the count. Thinking in the current assistant turn is counted as input."

The junior then asked what to do with the number. The senior suggested checking it before sending the real request, first to see that the conversation still fits the model's context window and then to keep usage within the usage tier, leaving some margin because the count is an estimate.